A skeptical team lead at a surveying firm doubts that two small prompt edits can rescue a cheap model, and asks for numbers. Claude Academy's Introduction to Evals course has a worked case, recorded in August 2026. Meridian, a fictional engineering consultancy, ran a 50-case eval that extracted the project ID, schedule status and top risk from monthly reports. Claude Haiku 4.5 scored 84%, under the accuracy floor, the 90% Meridian required before using a model. Meridian then stated in the prompt when `null` was the right answer and asked for the supporting quote first. On the same 50 cases, Haiku 4.5 rose to 100%, and on reports with no risk section it went from 50% to 100%. Results will differ on newer models, so the lead should try both edits on his own cases.